New applications were not being accepted as of October 13, 2026, Anthropic said, and the current cohort had filled. The statement describes the situation at that time, using the words "right now." It came seven days after the October 6, 2026 changelog entry on expanded member benefits, and the program that it concerns is Claude Startups.